**Q: I divided our monthly Claude API spend by total jobs and got one tidy average. A colleague says it's useless. Who's right?**

Your colleague, if those jobs are of different kinds. A traffic class is a distinct workload, such as an interactive support path or a nightly tagging job, and two classes remain different workloads even when they use the same API key. A "cost per task" figure blended across classes means nothing. When optimizing Claude API spend, list the classes first. Then build the cost profile, rank the cost levers, and run every later validation separately for each class, so that the interactive path and the nightly job each get their own number.